Elena runs a boutique fitness studio and has a few minutes between classes. She wants her monthly figures and a sense of whether the business is healthy, without hunting through separate messages to piece them together.

Anthropic's Small Business plugin handles this in its report-pack skill, which tells Claude to deliver the report pack and the business pulse together, never as two messages. The pack is the owner's custom report from the `report-builder` skill, and the pulse is the short health snapshot from the `business-pulse` skill. The rule is summed up as "One briefing, one read." The single message follows a fixed order: the pack summary first, then the pulse in two or three lines, then the workbook. The skill's reasoning is that a pack and a pulse arriving apart are two things to read, while together they make one briefing.